**We looked for our Claude plan in the Claude Console and assumed the subscription lives there. Wrong place?**

*We run Claude Models on Google Cloud (Anthropic managed), and I expected an Anthropic page for the subscription.*

Look on the Google side. Claude Models on Google Cloud (Anthropic managed) is the Claude API operated by Anthropic and reached through your Google Cloud project, and Google Cloud handles its access and billing. You manage the subscription and its billing in Google Cloud Marketplace, at https://console.cloud.google.com/marketplace. That is also where the subscription starts: you find the **Claude Models on Google Cloud (Anthropic managed)** listing and click **Subscribe**. Setting up the account requires permission to purchase in Google Cloud Marketplace on your billing account.